**One sixth of an advisory practice's time**

Only a sixth of a typical advisory practice's time is spent in client meetings. The rest, Anthropic wrote, is absorbed by preparing, planning and documenting what was discussed, which means piecing together information held in different systems. The one-sixth figure comes from Kitces research, and Anthropic cited it in announcing Claude for Financial Advisors, its suite of connectors and workflow skills for advisors.